`claude plugin marketplace remove` is the Claude Code shell command that removes a plugin marketplace. It also uninstalls the plugins that came from that marketplace. For a marketplace named `my-marketplace`, run:

```bash
claude plugin marketplace remove my-marketplace
```

This is the command to use when you are building and testing a marketplace and want to remove everything and start over.